**Q: How long does a Claude login last if our admins haven't set any limit?**

By default, a session remains active as long as the user stays active. A fixed maximum applies when an organization enables Shortened session length, a control that makes users sign in again after a set period regardless of activity. That control is available to Console Admins and, on Enterprise plans, to Owners, Primary Owners, and members with a custom role that has Identity & Access set to "Can manage." If you belong to several organizations, a limit set by another one can still reach you, because one session is used across all of them and the most restrictive setting takes precedence.